Splitting by both project and model held a brewery's Claude report to 3 days per request, so its developer wrote a loop that stitches small windows together. Yet the chart only ever shows the taproom chatbot's project.

A filter fits better than a grouping here. In the Usage and Cost Analytics API (project and tag reporting is in beta, header `analytics-usage-cost-2026-08-24`), the limits on grouping by project or project tag begin once a request groups by project, project tag or both. A request that merely filters isn't subject to them:

```
claude_project_ids[]=claude_proj_...
group_by[]=model
```

The same holds for a project tag filter such as `tags[claude_project][site][]=taproom`. Tag filters have their own cap of 20 values per request, and their keys and values are part of the URL, so they can appear in request logs.